# What gets inspected before and during a migration: a walkthrough

Running `/claude-api migrate`, the model-upgrade subcommand of the `claude-api` Agent Skill, involves four determinations about your code. Knowing them helps you predict the questions and the diff.

1. **Which language is this?** The skill reads project files to find out. A `go.mod` indicates Go, a `requirements.txt` indicates Python, and a `tsconfig.json` indicates TypeScript. The matching documentation is then loaded. In a project with several languages, Claude asks you which one applies.

2. **How much code is in scope?** A request that states only the target model is ambiguous, so the skill holds off on edits and asks. You pick the entire working directory, a subdirectory, or a list of files. It makes no difference whether the code uses the Messages API or Claude Managed Agents (beta); the question is identical.

3. **What role does each file play?** Ahead of editing, every file is classified as a caller, a model definer, or an opaque string reference. The model ID swap that follows works across all supported languages and extends to typed SDK constants:

   ```text
   Model.CLAUDE_OPUS_4_8 → Model.CLAUDE_OPUS_5_5
   ```

4. **Does the code run on a cloud platform?** Platform-specific model ID formats are preserved. An ID used on Amazon Bedrock, for example, still has its `anthropic.` prefix afterward. Changes for features that are unavailable on partner-operated platforms are skipped, so such code can end up with fewer edits than a migration would otherwise make.

To avoid the question in step 2, state a clear scope in the original prompt.